**Should I pattern match on the stream item itself? I wrote `switch (e)` in my Claude Managed Agents C# loop.**

Switch on `e.Value` instead. In the Managed Agents beta SDK for C#, `.Value` is where the concrete type lives, and that holds at two levels: for each item that `stream.Enumerate()` yields, and for each content block inside an agent message. To get the agent's words, project the blocks to their `.Value` and keep the text blocks.

```csharp
using var stream = await client.Beta.Sessions.Events.WithRawResponse.StreamStreaming(session.ID);
// Send the user message here.
await foreach (var e in stream.Enumerate())
{
    switch (e.Value)
    {
        case BetaManagedAgentsAgentMessageEvent message:
            foreach (var text in message.Content.Select(b => b.Value).OfType<BetaManagedAgentsTextBlock>())
                Console.WriteLine(text.Text);
            break;
    }
}
```

A real loop adds cases for tool calls and for the idle and terminated events.